A fitness club chain already labels its claude.ai projects by cost center, and the operations director assumes the same mechanism handles two new wishes. She wants a ceiling on what each employee can spend, and she wants Claude's behavior in Slack configured differently.

Neither job belongs to project tags, the beta Claude Enterprise feature that labels a claude.ai project, such as `cost_code` set to `CC-4410`, so that reports group usage and cost by code. To set a spend limit on each member, the developer uses the Spend Limits API. To change Claude's settings in Slack, the developer uses the Claude Tag API. Despite the word "Tag" in its name, the Slack settings that API changes aren't related to project tags. The chain keeps project tags for the finance reports and builds the other two features on those separate APIs.